An organization can remove Claude's file search, folder search, file reads and file write tools while leaving email working; attachments remain readable as long as Mail.Read is granted. Doing so means revoking every Files or Sites permission the tenant has granted in Microsoft Entra: Files.Read, Files.Read.All, Files.ReadWrite.All, Sites.Read.All and any others present. Leaving Files.Read.All in place would keep SharePoint files reachable even without Sites.Read.All. This is the OneDrive and SharePoint restriction for work or school accounts on the Microsoft 365 connector.